**Where to find a first Python example of sending Claude a picture**

Python developers who need a worked example of giving Claude an image, whether it sits on disk or lives at a web address, have a starter notebook in the Claude Cookbook. It encodes a local sunset photo for one Claude API request, then downloads a Machu Picchu photo from a URL for another, using the Anthropic Python SDK each time. Its title is "Getting started - how to pass images into Claude", and its publication date is March 3, 2024.